Replit Agent has an offline/online evaluation loop behind it. According to the description of Michele Catasta's session at Anthropic's Code with Claude event, this loop "turns weeks of engineering into compounding overnight gains." Catasta, President & Head of AI at Replit, covered the loop in that session alongside ViBench, his team's public vibe-coding benchmark that scores whether the generated app works.